The `agent.thread_context_compacted` event in Claude Managed Agents is emitted when the conversation history has been summarized so that it fits in the context. It includes a `pre_compaction_tokens` value, which lets a client see how much history was squeezed by the summarization. Like other session events, it has an `id`, a `processed_at` timestamp and a `type`.